Plugins that developers install at a retail company bring their own tool servers. The administrator, Kwame, has tested five of them and found a sixth that keeps misbehaving. He has been circulating both lists by email.

Claude Desktop on 3P can enforce them as managed policy in Code sessions. `allowedPluginMcpServers` produces `strictPluginOnlyCustomization` set to `["mcp"]`, an `allowedMcpServers` list holding his entries, and `allowManagedMcpServersOnly`, whether or not `managedMcpServers` is set. MCP servers bundled in marketplace or user-installed plugins then connect only when their URL matches an entry, and no such plugin's local (stdio) server is admitted.

`deniedPluginMcpServers` produces a `deniedMcpServers` list holding his entries, whether or not `allowedPluginMcpServers` is set, so he can deny the sixth server without an allowlist. A separately deployed Claude Code policy can replace either result.